**Q: My understanding is that the Zoom plugin's macOS Meeting SDK skill handles custom UI as well as Zoom's default UI. Correct?**

That is correct. The description of `zoom-meeting-sdk-macos`, a skill in the partner-built Zoom plugin for Claude (repository anthropics/knowledge-work-plugins), reads: "Use when embedding Zoom meetings in macOS with default/custom UI, PKCE + SDK auth, host start/join flows, and desktop meeting feature controllers." Four areas are therefore in scope. The first is the meeting interface, in either default or custom form. The second is authentication, which combines PKCE with SDK auth. The third is the flows for a host starting a meeting and for joining one. The last is the desktop meeting feature controllers.